A recipe app runs Claude Opus 5.5 through the Messages API on Amazon Bedrock, the platform listed separately from Amazon Bedrock (bedrock-runtime). Now and then a user sees a blank card, yet the logs show HTTP 200 and no error.

One cause to check is a classifier refusal. Safety classifiers are checks on requests and responses, and when one declines, the response carries no answer or only part of one. On Amazon Bedrock, classifier refusals are available in the Messages API, where they are always on, for eight models: Claude Fable 5.1, Claude Mythos 5.1, Claude Fable 5, Claude Mythos 5, Claude Opus 5.5, Claude Opus 5, Claude Sonnet 5.5 and Claude Haiku 5.5.

Claude Opus 5.5 is among them, so the app should check `stop_reason` before reading the content. The value `refusal` identifies a declined request, which another model can usually answer.